**Q: We've been doing customer research for our startup for a while, and my cofounder is itching to code. How do we know we're done with the idea phase?**

Anthropic's Founder's Playbook for AI-native startups gives a three-question test for leaving what it calls the Idea stage, and you need a yes on all three:

1. Is the problem real and specific?
2. Does your solution address the actual problem?
3. Do you have enough signal to justify building?

The second question has a catch. By the actual problem, the guide means the one your validation process revealed, which is sometimes the problem you originally assumed and sometimes a different one. Two yes answers out of three would not meet the guide's bar.